Mei has a small shell script that prints her research lab's recent agent runs. It was written for `api.anthropic.com` and carries the line `-H "Authorization: Bearer $ANTHROPIC_API_KEY"`. The lab now works through AWS, and she has changed the address but left the API key line in place.

That line has to be replaced. On Claude Platform on AWS, a request to List Sessions (`GET /v1/sessions`, the beta Claude API endpoint that lists Managed Agents sessions) is authenticated with SigV4, the AWS method of signing a request with AWS credentials, instead of the bearer API key. In curl the signing takes two options:

```bash
--aws-sigv4 "aws:amz:$AWS_REGION:aws-external-anthropic" \
--user "$AWS_ACCESS_KEY_ID:$AWS_SECRET_ACCESS_KEY"
```

Mei deletes the `Authorization` line, adds these two, and calls `https://aws-external-anthropic.$AWS_REGION.api.aws/v1/sessions`. She also adds the `x-amz-security-token` and `anthropic-workspace-id` headers that the AWS curl example sends.